The head of a credit research team needs to explain to new analysts, in order, what happens between typing a bond's identifier and receiving a finished valuation write-up.

For the `/analyze-bond-rv` command in the LSEG Financial Analytics Plugin, the sequence has six steps:

1. Gather the bond identifiers from the user.
2. Price the bond or bonds with `bond_price`.
3. Get the risk-free yield curve with `interest_rate_curve`.
4. Get the credit spread curve with `credit_curve`.
5. Run scenario analysis with `yieldbook_scenario`.
6. Synthesize the report.

Four of these steps are calls to LSEG tools, which fits the plugin's design: each command orchestrates 4-5 tools into one analysis so that users do not call them one at a time. The first step collects the inputs and the last one turns the tool results into the deliverable.